Sybill's listing in the Claude marketplace names four uses for the plugin with Claude. The first is surfacing action items from calls, and the second is identifying at-risk deals. The third is preparing for meetings with full conversation history. The fourth is spotting patterns across a team's interactions. Sybill is a plugin for asking AI about sales calls, deals and pipeline.